Amara maintains a small server that lets AI assistants look up bus timetables for a regional transit operator. She has written the lookup functions, but she is unsure how the server announces that it offers callable operations, and whether it can say that the menu of operations may be updated later.

In Model Context Protocol (MCP) version 2026-07-28, those callable operations are tools, and any server that supports them MUST declare the `tools` capability:

```json
{
  "capabilities": {
    "tools": {
      "listChanged": true
    }
  }
}
```

The `listChanged` flag answers her second question. It indicates whether the server will emit notifications when the list of available tools changes. Amara plans to add a service-alerts tool later and wants her server to notify clients when that happens, so she declares `listChanged` as `true`.